Async tools on the Claude Messages API run in the background and deliver their final output later, and that output calls for three precautions. First, it should repeat whatever identifies the work, in error messages as well; the `run_tests` tool in Anthropic's async tool loop tutorial starts its output with the package name. Second, real output such as a test log can include text from outside the developer's control and should be treated as untrusted. Third, a tool that takes a risky step, such as a deploy or a payment, should follow Anthropic's guidance "Handle async tool output safely".